**Briefing: the NOS news connector for Claude**

NOS is a connector, an add-on that gives Claude tools tied to an outside service, and it is listed in the Claude marketplace at claude.com/marketplace/plugins/nos. Its subject is news. According to its listing, users can put news questions to Claude through the connector and receive answers "based on the best of nos.nl." That phrase is the listing's own description of the material behind the answers.

**Purpose.** The connector is meant for keeping up with current events from inside Claude. The English description opens with "Stay up to date with the NOS connector in Claude," and goes on to say that users can easily ask their news questions.

**Tools.** Two tools come with the NOS connector:

- `latest_articles`
- `search_articles`

Both names end in `_articles` and are written in lowercase with an underscore.

**Languages.** The marketplace entry appears in English and in Dutch. Its tagline joins the two languages with a hyphen: "View the latest news - Bekijk het laatste nieuws". The longer description is doubled in the same way, with the English text first and the Dutch text after it. The Dutch version begins "Blijf bij via de connector van NOS in Claude" and, like the English, names nos.nl as the basis for the answers.

**Access.** The listing carries an "Add to Claude" link, which opens in a new tab.